@quickdesign/cli is the command-line interface for QuickDesign (quickdesign.io), distributed as an npm package. Its README describes it as built so that anyone, or any Claude Code agent, can drive the full QuickDesign stack from a terminal. That README sits in the `quickdesign` folder of Anthropic's GitHub repository anthropics/claude-plugins-community, a read-only mirror of the community plugin marketplace. The repository is marked deprecated: it will be archived and then deleted, and it directs users to claude.ai/plugins instead.